Throwaway virtual machines are piling up at a video captioning service. Each one is created for a single agent job, yet the process inside moves on to look for more work after that job, and the machine is never reclaimed.

The `ant` CLI for self-hosted Claude Managed Agents (beta) has two worker commands, and the machines are starting the wrong one.

- `ant beta:worker poll` claims work items from the environment's queue and runs each session in process. Given `--on-work`, it calls your script for each work item instead.
- `ant beta:worker run` handles one session that has already been claimed, then exits.

A sandbox that exists for one session should use `ant beta:worker run` as its entrypoint. The captioning team can keep `ant beta:worker poll --on-work` on a separate host, with a script that creates a machine for each claimed work item.